**Traffic carried by the app proxy in Claude Desktop on 3P**

The app proxy in Claude Desktop on 3P is the proxy from `egressProxyUrl` or `egressProxyPacUrl` if either key is set, and otherwise the one from the OS proxy settings. It carries these connections:

- The app window, in-app sign-in, the connection test and the model list
- Web Fetch in the Claude tab
- Remote managed MCP servers
- The sandbox download from `downloads.claude.ai`
- Telemetry and crash reports to Anthropic, if they are enabled